**Some of our staff are on older Claude Desktop builds. Will `disableRemotePreviewScripts` protect them too, or do I need something extra?**

It depends on the version and the pane. The key, which stops scripts in HTML files opened from SSH or WSL sessions, works in the Browser pane from Claude Desktop v5.1231.0 onward. The file pane needs v7.37095.0 or later.

On builds older than v5.1231.0, you can still stop scripts in the Browser pane's HTML previews by also setting `disableBrowserExternalNavigation`. That fallback is broader: it turns off external browsing as well. It also has effects on Cowork and chat, so check those before you deploy it.